**Q: I'm new to this. What should I see when the Rust client from the MCP "Build an MCP client" tutorial starts up properly?**

Three things happen in order. First, the client starts the Model Context Protocol (MCP) server you named on the command line and connects to it. Second, it prints the protocol version it negotiated with the server, along with the tools that server offers. With the weather server from the MCP server quickstart, the line looks like this:

```text
Connected over protocol 2026-07-28 with tools: ["get_alerts", "get_forecast"]
```

Third, it opens an interactive chat session where you enter queries, see tool executions and get responses from Claude. The chat step needs an `ANTHROPIC_API_KEY`. Without one, the client stops after the connection line and prints how to set the key.